Access Transparency gives an organization an audit record, through the Compliance API, of human views of its covered content by Anthropic personnel. One of its exclusions depends on where data is stored. On Claude Platform (the Claude API), Access Transparency has no record for data kept in customer-owned storage, so the organization's Activity Feed does not carry Access Transparency records for that data.